**Q: How many beta headers does the advisor need? I'm guessing one for the tool itself, plus extras for `max_uses` and caching.**

Just one is required: `advisor-tool-2026-03-01`. No separate header is listed for `max_uses`, `max_tokens` or the caching options, which are settings of the advisor tool on the Messages API. The advisor tool is in beta and pairs a faster executor model with a higher-intelligence advisor model.

The header is listed only for the Messages API, where you add a tool of type `advisor_20260301` to the request's `tools`. Claude Managed Agents is not named for this header. There, the advisor is part of the agent's configuration: you set `advisor` to `{"type": "enabled", "model": ...}` in the `multiagent` block, and that setting has no `max_uses`, `max_tokens` or `caching` options.